For a voice-ordering kiosk at a burger chain, slow replies matter as much as wrong ones, and the team's eval also includes a model under a custom name. They want speed and spend shown with readable names and units, and they want to supply that model's rates. The Claude API skill's hill-climbing workflow (`/claude-api hillclimb`), which reruns a fixed eval after each change, handles both in its state file, `_state.json`. Each entry of `perf_fields` has an `id`, a `label` and a `unit`, and `prices` maps a model name to its input and output rates:

```json
"perf_fields": [
  {"id": "cost_usd",  "label": "Cost",    "unit": "$"},
  {"id": "latency_s", "label": "Latency", "unit": "s"}
],
"prices": { "my-custom-model": {"in": 2.0, "out": 8.0} }
```

Both keys are optional, and `perf_fields` overrides what the report would otherwise infer from the data.